`cache_creation_input_tokens` in a Claude API response's `usage` counts the tokens written to the prompt cache. Its value equals the sum of the fields in the `cache_creation` object, which divides writes by lifetime into `ephemeral_5m_input_tokens` and `ephemeral_1h_input_tokens`:

```json
{
  "usage": {
    "input_tokens": 2048,
    "cache_read_input_tokens": 1800,
    "cache_creation_input_tokens": 248,
    "output_tokens": 503,
    "cache_creation": {
      "ephemeral_5m_input_tokens": 148,
      "ephemeral_1h_input_tokens": 100
    }
  }
}
```

In this response, 148 plus 100 gives the total of 248.